At a small florist chain, the part-time administrator faces three choices for a blocked app and leans toward the one called **Trusted**, since she trusts the vendor. The app is the Claude Console, which a developer needs for a card-message generator built on Claude Models on Google Cloud (Anthropic managed).

The **Access to Google data** options in the Google Admin console differ in reach:

- **Specific Google data** lets the app request only the specified scopes: `openid`, `email` and `https://www.googleapis.com/auth/claude.api`, all three required.
- **Limited** gives access to unrestricted Google services only and suits organizations that restrict none.
- **Trusted** opens all Google services, restricted and unrestricted. The Claude Console requests just those three scopes, but **Trusted** doesn't hold it to them.

**Trusted** is for cases where neither other option can be used. Her chain restricts no Google services, so **Limited** fits.